Lucia, a platform engineer, is setting up a tool that lets colleagues ask questions about the company's scripts and technical references through Claude on Google Cloud's Vertex AI. A second intake folder will receive whatever other teams drop in, and nobody can tell her the formats in advance. She needs a way of cutting text into pieces that will hold up in both cases.

Her tool is a RAG (Retrieval Augmented Generation) pipeline, which retrieves pieces called chunks and inserts them into prompts. Character-based chunking, which divides text into chunks of approximately equal character count, answers both needs. It is the most reliable option for code or technical content, and it is the safest bet for unknown document formats. Because fixed-length cuts can break words and drop context, Lucia should add overlap, so that each chunk includes some characters from its neighbors.